After approving a report for a client family, an advisor at a two-person firm sees that the portfolio software has returned a web address for the finished document. He expects Claude to open it and quote the numbers inside.

The Claude for Financial Advisors plugin from Anthropic rules that out for report-only portfolio systems, those whose tools run reports but return no structured holdings. Its principle is that "a report run returns the report, not data you have read." When a run returns a link to the finished report, Claude is told to hand the advisor that link and say what it is and the period it covers. Claude is never to fetch the link in order to extract figures, and never to treat having produced a report as having read its data.